A `Refusing to use <path> as an isolation worktree` error from Claude Code most often goes on to say that the directory's git metadata resolves into the main checkout. Two examples: the directory's `.git` file points at the main repository's own `.git` directory, or a `core.worktree` redirect makes git resolve the working tree to the main checkout. A worktree is meant to be a separate working directory, yet in such a directory an ordinary command like `git reset --hard` would act on the main checkout rather than on the worktree.